`CLAUDE_CODE_DISABLE_WEB_FETCH` set to `1` turns off Claude Code's WebFetch tool, and so does a `WebFetch` entry under `deny` in a settings file. Look for these two when Claude can't fetch any page and `/status` shows neither `HIPAA` under `Organization configuration` nor a policy that failed to load. To turn WebFetch back on, remove the rule, or unset the variable and start a new session. A rule that lives in managed settings has to be removed by your administrator.